**Q: I need Claude's web fetch to skip the cache. Which version has that, and what's different in the others?**

The cache-bypass option arrives with `web_fetch_20260309`. Web search and web fetch versions on the Claude API are capability-keyed: each new date adds a capability, and the old and new versions are both current. The additions are:

- `web_search_20260209` and `web_fetch_20260209` add dynamic content filtering over their predecessors.
- `web_fetch_20260309` adds the cache-bypass option.
- `web_search_20260318` and `web_fetch_20260318` add response-inclusion control.

Choose according to the capability your application needs. An integration that needs none of these can stay on `web_search_20250305` or `web_fetch_20250910`. All of these versions are server tools that run on Anthropic's infrastructure without a beta header, and supported models vary by version.